While trimming an allowlist for a game studio, Oona finds two Datadog addresses and wonders whether she has to handle each one separately: `http-intake.logs.us5.datadoghq.com` and `browser-intake-us5-datadoghq.com`.

Both are intake hosts that Claude Code uses for optional operational telemetry and nothing else. One environment variable, `CLAUDE_CODE_DISABLE_NONESSENTIAL_TRAFFIC`, disables both. Oona sets it before Claude Code launches, because shell variables are read once at startup, and leaves both hosts off the list.

The studio's backend group runs Claude Code on a third-party provider, Amazon Bedrock. Sessions on third-party providers never send to these two hosts. That remains true even when a platform sets `CLAUDE_CODE_PROVIDER_MANAGED_BY_HOST` and telemetry metrics default on, so that group needs no Datadog entries either way.